# The three parts of a prompt whose reply goes straight to a user

An app built on Claude Platform often passes Claude's reply directly to a person, for example as a text message or a push notification. No one reviews the reply along the way, and whatever Claude writes is what the user receives. The prompt therefore has to tell Claude where the reply is going, how it should look, and what to leave out.

A clear and direct prompt covers those needs with three parts: context, output format, and constraints. Each part answers a question that a new colleague would ask before starting the same task.

| Part | What Claude learns from it | Questions it answers |
|---|---|---|
| Context | What the reply is for, where it goes, and who reads it | "Is this a text or an email? Who is it from? Does anyone check it before it goes out?" |
| Output format | What the reply looks like, such as its length and whether it can use Markdown | "How long should it be? Can it have bold text or a list?" |
| Constraints | What the reply must stick to or leave out | "Should it name the treatment? Should it give advice?" |

The sample questions come from a dentist's booking app that texts each patient a reminder the day before a visit. For that app, the context says that the reply is a text message sent without review. The output format settles the length and rules on Markdown, the syntax in which asterisks mark bold text and hyphens mark list items. The constraints decide whether the treatment is named and whether the reminder offers advice about the visit. In a finished prompt, each part can take its own paragraph.